Spreadsheet in hand, an engineer on an email-sorting product has spent a week swapping settings manually and logging the cost of each run. The Claude API skill automates that search inside Claude Code with two commands, run in sequence.

The first profiles where tokens go and applies the cost levers in order, caching first. It belongs before any search for savings:

```text
/claude-api cost-optimize
```

The second searches for a cheaper configuration. The engineer runs it afterward, in the directory that holds the product's evaluation:

```text
/claude-api hillclimb
```

A search result is trustworthy only with two precautions: a held-out split of tasks that the search never reads, and repeated baseline runs before the first change. A search can also end without keeping anything, as one of Anthropic's did on earlier models.